**Removing the reply rating buttons**

Administrators of Claude Desktop on third-party (3P) have two ways to take away the buttons that let users rate Claude's replies. One works in any version but halts every event that the desktop application itself exports: set `otlpDesktopLogLevel` to `off`. The other requires Claude Desktop 20.10192.0 or later, so devices should be updated beforehand, since older versions don't know the key. That option is `rateChatsEnabled` with the value `false`.

```json
{
  "rateChatsEnabled": false
}
```